Steering a Claude Managed Agents session from a browser gives you messages, interrupts, and tool call approval or denial in the Claude Console's session viewer. The ant CLI (1.32.0 or later) can host that viewer on `127.0.0.1`, print its address, and keep serving until Ctrl+C. Request it with `--web` on `ant beta:sessions connect`, which launches the browser unless `--no-browser` is also given:

```bash
ant beta:sessions connect sesn_011CZkZAtmR3yMPDzynEDxu7 --web --no-browser
```